A brewery's operations lead is about to paste cleanup commands into a terminal when she notices that they all say `mcp-tunnel`. Her copy of the stack linking Claude to the fermentation logs was deployed as `cellar-tunnel`.

The commands for removing one install of a Claude Enterprise MCP tunnel follow these conventions unless a step says otherwise:

- **Helm:** commands use `values.yaml` and the name `mcp-tunnel`.
- **Docker Compose:** commands run in the install's deployment directory.
- **Another install name:** that name replaces `mcp-tunnel` in every step and command for that install, including in linked procedures.
- **Argo CD or `kubectl apply`, including Kustomize:** follow the Helm instructions wherever the tool has none of its own.

For her Helm install, `kubectl -n mcp-tunnel get secrets` becomes:

```bash
kubectl -n cellar-tunnel get secrets
```